RocketReach, a plugin for Claude Code and Cowork in the Claude marketplace, includes five components. They are build-list, enrich-company, enrich-person, prospect and verify-email. The marketplace listing presents these five under the heading "What's included," each with a short description of what it accepts and what it returns.